**Q: I left a Claude Science chat in Claude alone for a while, came back, and Claude had to reload my dataset. Did I lose data?**

Your files are safe. Claude Science now runs in a chat in Claude rather than in a separate app, and its code runs in the cloud by default. There, data loaded into memory may be cleared sooner once a chat sits idle. Files aren't deleted when that happens, but Claude may have to rerun code to load the data again.

Another difference to know on Team and Enterprise plans: certain features, such as searching scientific databases and connecting to remote compute, may not be available for your organization.